**Where is Cowork chat history kept, and does Anthropic's retention policy clean it up?**

The answer turns on where the session ran. On Claude Team and Enterprise plans with separate Chat and Cowork options, a local session (one that runs on the user's computer) keeps its conversation history on that computer. Anthropic's standard data retention policies don't apply to that history, and admins have no central way to manage or delete it. Claude Enterprise admins can still retrieve the content through the Compliance API.

Sessions in the cloud, which run on Anthropic's infrastructure, work differently: the sessions and their files are saved to the member's Claude account.